Download Plugin Version Archive is an endpoint of Anthropic's organization Plugins API. It returns the `.zip` archive of a single Plugin version, exactly as that archive is stored. The Plugin and the version are both named in the path:

```
GET /v1/organizations/plugins/{plugin_id}/versions/{version}/content
```

When the Plugin being downloaded comes from a member's personal plugin marketplace, the download can be recorded on the Compliance API activity feed.